System prompt injection is how Claude Managed Agents tells an agent about its memory stores. These stores (public beta) are collections of small text documents that persist across sessions and are mounted as directories in the session container. For each mount, a short description is added automatically, covering four things: the name, the path, the `instructions` given at attachment, and the access level. The developer does not have to mention the store for the agent to know that it exists.